**Everyone talks about putting Cowork plugins on "the company marketplace," but I honestly have no idea whether we have one. What do I do?**

That's a normal spot to be in, because the distribution path for a Claude Cowork plugin depends on what your admin has set up. A private marketplace is a catalog of company-approved plugins that an admin manages. Some organizations have one running, with a clear owner to hand plugins to, and others haven't set one up yet.

If you don't know who could get your plugin onto the marketplace, finding that person is your next step. The owner might be a team lead, an enablement or operations owner, or IT. Once a marketplace is running, you bring them the plugin and they publish it.